Covering all of GitHub's features for Claude by hand requires a very large number of tools, each with its own schema and function. A developer would be writing, testing, and maintaining code such as:

```
get_repos()
create_repos()
search_issues()
create_issue()
update_issue()
create_file()
```

The list grows long because GitHub spans repositories, pull requests, issues, projects, and more. This workload is the problem that the Model Context Protocol (MCP) solves, by letting a specialized MCP Server hold those tools instead.